Claude Docs became the name of Anthropic's developer documentation on September 16, 2025, when Anthropic Docs at docs.anthropic.com moved to docs.claude.com. A second move followed on November 19, 2025. On that date Anthropic launched a new documentation platform at platform.claude.com/docs, placing the docs side by side with the Claude Console for a unified developer experience, and said that docs.claude.com would redirect to the new location.